**Q: My team lead wants a reason to add RAG to our Claude API app. What do we actually gain?**

Retrieval Augmented Generation (RAG), which splits documents into chunks and sends Claude only those relevant to a question, offers four benefits:

- **Focus:** Claude works with only the most relevant content.
- **Scale:** the technique extends to very large documents.
- **Breadth:** it handles multiple documents.
- **Efficiency:** its smaller prompts are cheaper and run faster.

Give your lead the costs as well. RAG requires a preprocessing step to chunk the documents and a search mechanism to find relevant chunks, and the chunks it includes might miss context that Claude needs. Your team has to judge whether those gains outweigh the added complexity for your application.